**Where the tunnels sit in a List Tunnels response**

Code that parses a list of MCP tunnels from the Anthropic Admin API reads two things from the response body: the tunnels themselves and a marker showing whether more remain. The tunnels arrive as an array under `data`, each entry typed as `BetaOrganizationTunnel`. The marker is `next_page`, which holds a cursor string while further results exist and `null` once they run out. This is the shape returned by `GET /v1/organizations/tunnels`, a deprecated endpoint that stays available only for a migration window. New integrations should call the Claude API's `/v1/tunnels`.